Quotes, historical data, option chains and option expiries each have a matching tool that Claude can be given for a user with a Questrade brokerage account: `get_quotes`, `get_historical_data`, `get_option_chain` and `get_option_expiries`, in that order. These four market data tools belong to the Questrade MCP server, whose Claude marketplace listing says users can get live market data through conversation.